Hannah's spec for a delivery drivers' app says that a panel collapses on phones. The engineer later meets a similar panel that the spec never mentioned and cannot tell whether to treat it the same way, because Hannah wrote the rule without its reason.

The fourth principle of the `design-handoff` skill is "Describe the why". The skill sits in the design plugin of Anthropic's GitHub repository anthropics/knowledge-work-plugins and guides Claude in producing developer handoff documentation. It holds that explaining the reason behind a design decision helps developers make good judgment calls. Its example sentence is: "This collapses on mobile because users primarily use one-handed".

Applied to Hannah's spec, the principle means following the instruction about the panel with a "because" clause that states her actual reason.